The data residency multiplier is a 1.1x factor on standard token rates, and it covers Claude Managed Agents as well as the Messages API. For Managed Agents, it takes effect when an agent's `model.inference_geo` is pinned to `"us"`. The setting belongs to the agent, so tokens consumed by every session that runs this agent are billed at the higher rate. US-only inference on the Messages API carries the identical multiplier.